**Minimal body for Create Federation Issuer**

Create Federation Issuer (`POST /v1/organizations/federation_issuers` in the Claude API) needs just two body parameters, `issuer_url` and `name`, to register an OIDC issuer for workload identity federation:

```json
{
  "issuer_url": "https://token.actions.githubusercontent.com",
  "name": "github-actions"
}
```

This body omits `jwks` and `check_jti`. The example response to it shows `jwks.type` as `"discovery"` and `check_jti` as `true`, which match the defaults: signing keys resolved through OIDC discovery, and single-use enforcement for tokens that carry a `jti` claim.